A lawyer who recently left a large firm to practice alone has no associates to hand work to. She wonders whether other solo attorneys have found an AI assistant useful, and whether senior lawyers trust it too.

Anthropic's case study on Law&Company quotes two users of SuperLawyer, Law&Company's Claude-powered legal assistant in South Korea. A partner attorney with 15 years of experience said, "Tasks that used to take 3 hours to 2 days now take minutes, allowing me to devote more time to high-priority tasks." A solo practitioner said, "SuperLawyer enables the modularization of case handling—it's like how a single developer using Claude can be as effective as a team of 10 junior developers." The case study describes the impact on independent lawyers like her as even more dramatic than for partners.